**The `artifact_version_id` path parameter**

`artifact_version_id` is the path parameter of the Claude API compliance endpoint `GET /v1/compliance/apps/artifacts/{artifact_version_id}`. It is a string, and it holds the tagged ID of an artifact version, for example `claude_artifact_version_abc123`. The artifact ID, which looks like `claude_artifact_abc123`, is a different identifier and is not what this parameter expects.

```
GET /v1/compliance/apps/artifacts/claude_artifact_version_abc123
```